**Asking the user before a destructive Bash command in Claude Code**

User confirmation on potentially destructive shell commands comes from a hook that returns 'ask' instead of 'approve'. In Claude Code, a PreToolUse hook of type "prompt" matching "Bash" receives the command text through `$TOOL_INPUT.command` and looks for 'rm', 'delete', 'drop' or other destructive operations:

```
Command: $TOOL_INPUT.command. If command contains 'rm', 'delete', 'drop', or other destructive operations, return 'ask' to confirm with user. Otherwise 'approve'.
```

Commands without such operations are to be approved. Anthropic's plugin-dev plugin gives this the name Permission Confirmation in its "Common Hook Patterns" reference.